**Looking up a company or its KPIs from an AI app**

For key performance indicators (KPIs), the tool names to know are `bulk_lookup_kpis` and `fetch_kpis_by_single_company`. Company lookups go through `bulk_lookup_companies`, `fetch_single_company` and `get_company`, and related company material has its own tools in `fetch_company_report`, `get_company_industries`, `get_company_issues` and `get_company_issue_by_id`. Every one of these belongs to the Speeda connector, listed in Claude's marketplace as a way to bring Speeda's business intelligence on companies, industries and markets into AI tools.